**Q: I want to approve a colleague's request and give them $500 a month. We're billed in dollars, so do I just send `"amount": 500` to the Claude API?**

No, that has two problems. In the Approve Spend Limit Increase Request endpoint, `amount` is a string, and it is counted in minor units, which are cents for USD. It must be a non-negative integer decimal string. The body for a $500.00 monthly per-user limit in a USD-billed organization is:

```json
{"amount": "50000", "period": "monthly"}
```

Sending `"500"` would set a limit of only $5.00. The `period` field accepts `"daily"`, `"monthly"` or `"weekly"` and is optional; when you leave it out, the limit uses the period the member was blocked on. Post this body to `/v1/organizations/spend_limit_increase_requests/{spend_limit_increase_request_id}/approve`.